**Decision guide: matching a need to Anthropic Sandbox Runtime**

Anthropic Sandbox Runtime (`srt`) restricts processes at the operating-system level. Each condition below points to the feature that covers it.

**If a process should reach only certain hosts or domains,** use the network restrictions, which cover HTTP/HTTPS and other protocols.

**If a process should read or write only certain files and directories,** use the filesystem restrictions.

**If access to local inter-process communication (IPC) sockets matters,** use the Unix socket restrictions.

**If you want real-time alerts about violations,** check the platform. Violation monitoring is described for macOS, where it taps into the system's sandbox violation log store.

**If the process is a Model Context Protocol (MCP) server,** wrap it in `.mcp.json`. This is a key use case. Set `"command"` to `"srt"` and move the original command into the arguments, as shown for the filesystem MCP server:

```json
{
  "mcpServers": {
    "filesystem": {
      "command": "srt",
      "args": ["npx", "-y", "@modelcontextprotocol/server-filesystem"]
    }
  }
}
```

**If the machine runs Windows,** expect the sandboxed process to run under a dedicated local user account named `srt-sandbox`. Three controls accompany it: a Windows Filtering Platform egress fence keyed on that account's security identifier (SID), a write-restricted token, and explicit access control entries (ACEs) on the working tree.

**If you need fixed APIs and configuration formats,** note that the runtime is a beta research preview developed for Claude Code, and both may evolve.